Lucia, a freelance developer, has a Python search function and has been describing it to Claude in a paragraph of the prompt, hoping for parseable replies. She wants a proper way to say what the function does and which argument it takes.

Claude tool use provides one. A tool is a dictionary with a `name`, a `description`, and an `input_schema` of `"type": "object"` that lists `properties` and the `required` ones. The Claude Cookbook "Tool choice" notebook defines its mock search tool, which does not really search the web, this way:

```python
web_search_tool = {
    "name": "web_search",
    "description": "A tool to retrieve up to date information on a given topic by searching the web",
    "input_schema": {
        "type": "object",
        "properties": {
            "topic": {"type": "string", "description": "The topic to search the web for"},
        },
        "required": ["topic"],
    },
}
```

She passes it to `client.messages.create` in the Anthropic Python SDK as `tools=[web_search_tool]`.